**Q: Ctrl+O is supposed to get me into focus view in Claude Code, but now it just shows the transcript. What happened?**

Focus view moved to its own command. Claude Code 2.1.110, released April 15, 2026, narrowed `Ctrl+O` so that it toggled between the normal transcript and the verbose (detailed) transcript only. The release introduced a new command to toggle focus view separately:

```
/focus
```

So the two controls are independent as of that release. Press `Ctrl+O` when you want to change how much transcript detail you see, and type `/focus` when you want to turn focus view on or off.